After three acquisitions, a car-rental group owns a Go pricing service, a Ruby returns desk, a PHP reservations site, and a C# fleet tool. A platform engineer is writing one setup script so that all four can draft customer emails with Claude through the group's Google Cloud project.

The SDK client for Claude Models on Google Cloud (Anthropic managed) is available in each of these languages. It is in beta, and it handles resolving Google credentials and building the base URL from the project, location, and workspace ID. The script needs one install command per language:

```bash
# Go
go get github.com/anthropics/anthropic-sdk-go/v2/googlecloud
# Ruby
gem install anthropic googleauth
# PHP
composer require anthropic-ai/sdk google/auth
# C#
dotnet add package Anthropic.GoogleCloud
```

Ruby and PHP each name two packages: `anthropic` with `googleauth`, and `anthropic-ai/sdk` with `google/auth`.